The self-hosted Agent Proxy, a public beta proxy that an organization runs in its own network for sessions in a self-hosted environment, doesn't keep session content away from Anthropic. With or without it, what Claude reads and writes in a session reaches Anthropic, for example in the session's transcript. For Claude Tag sessions, and for the sessions and routines they start, Anthropic can also keep network events for requests through the proxy, on a best-effort basis.